`client.beta.files` is the SDK namespace for the Claude Platform Files API as it is used with Claude Managed Agents. It holds five operations: `upload`, `list`, `retrieveMetadata`, `download` and `delete`. Together they upload and manage files for use as session resources and fetch the files that an agent wrote to `/mnt/session/outputs/`. Their TypeScript forms are:

```ts
client.beta.files.upload({ file })
client.beta.files.list({ scope_id, betas: ["managed-agents-2026-04-01"] })
client.beta.files.retrieveMetadata(id)
client.beta.files.download(id)
client.beta.files.delete(id)
```